# Decision guide: gateway settings for the Claude Office add-in

An organization that runs an LLM gateway can point the Claude Office add-in at it. In the setup wizard of Anthropic's claude-for-msft-365-install plugin this path involves no provisioning. The admin supplies `gateway_url` (the base URL) and `gateway_token`, then answers four questions.

**Is the token the same for everyone?**
If it varies per user, put it in per-user config instead of the manifest.

**Which API format does the gateway expose?**
- Anthropic's `/v1/messages`: leave `gateway_api_format` unset. This is almost always the case, and LiteLLM, Portkey and Kong default to it.
- A pass-through to Bedrock (`/model/{id}/invoke…`): set `gateway_api_format` to `bedrock`.
- A pass-through to Vertex (`…:rawPredict`): set it to `vertex`.

The last two choices apply only to a thin proxy that preserves the upstream wire format. With either one, `gateway_url` points at the pass-through path, for example `https://litellm.acme.com/bedrock` or `…/vertex_ai/v1`.

**Is the format `vertex`?**
Then two more values are required, `gcp_project_id` and `gcp_region` (typically `us-east5`). The add-in builds the request URL with both as path segments.

**Which header carries the token?**
- `x-api-key: <token>` is the default and needs no setting. LiteLLM, Portkey and Kong accept it out of the box.
- `Authorization: Bearer <token>` is common for custom or enterprise gateways. Set `gateway_auth_header=authorization` to use it.

An admin who doesn't know the answer runs the wizard's Step 6 smoke test with `x-api-key` first. A 401, with "no Authorization header" in the gateway logs, shows that `authorization` is the right value.